**Spotting edits to an MCP server's configuration**

Edits to the configuration of an MCP server are visible in the activity feed of the Claude Compliance API (`GET /v1/compliance/activities`). Adding a server to the organization is logged as `mcp_server_created` and removing one as `mcp_server_deleted`, while an update to its configuration has a type of its own. That record is the `McpServerUpdated` object, and its `type` value is `mcp_server_updated`.